The privacy policy exercise in AI Fluency for Scientists (beta), a Claude Academy course, shows how to validate Claude's answers about a policy. The prompt in claude.ai ends with this request:

```
For each question, give me a short answer, and cite the specific language from the privacy policy.
```

Once the answers arrive, the user finds every quote in the policy and reads the whole section around it. That reading is what confirms whether each answer matches the document.